A father in Adelaide uses several apps and websites, Claude among them, and wonders whether anyone in Australia has actual legal authority over online services, or whether reporting to each company is all there is.

The body that he is looking for is the eSafety Commissioner, the Australian Government's independent online safety regulator. One of its functions is protecting Australians by using its legal powers, and it does so via its complaints reporting schemes. Those powers reach across most online services and platforms; "most" is the stated extent, so he should not read it as every service. The Claude Help Center article "Report a Concern: Australian DIS Standard compliance" lists this function and links both to the Commissioner's website and to instructions for referring a matter.